**Bringing a course catalog and team administration to an AI assistant**

Someone who wants an AI assistant to reach DataCamp's learning content, and also to handle administration for a team of learners, can find a plugin for both jobs in the Claude marketplace. The tagline on its page reads "DataCamp catalog and team admin for your AI assistant." That plugin is named simply DataCamp, and its page is claude.com/marketplace/plugins/datacamp.